**Q: Our Claude org lists shared artifacts by default. I see two similarly named update types about this in the compliance activity feed. Why two?**

One records the setting and the other records a time. In `ClaudeOrganizationSettingsUpdated` activities from `GET /v1/compliance/activities`, `artifact_listed_by_default_enabled` logs a change to the setting that lists artifacts shared across the organization by default, and its values are booleans or null.

The type `artifact_listed_by_default_since` logs a change to the time from which artifacts shared across the organization are listed by default. Its values are date-time strings or null, and artifacts created before that time are not listed by default. Read the first type to learn whether default listing was switched on or off, and the second to learn when the starting time moved.